**Picking up yesterday's session where it left off**

Hana's data engineers often leave a cloud session overnight and resume it in the morning. Claude pushed its commits the evening before, and they want the resumed session to build on those commits.

Their sessions run in a Claude Code self-hosted environment, in public beta on Team and Enterprise plans, where runner processes on the company's infrastructure execute each session. A Stop hook, which runs when Claude finishes responding, already prompts Claude to commit and push. For resumed sessions, Hana also sets the `--push-outcome-on-release` flag, and she sets it on every runner in the environment. A resumed session then starts from the commits that Claude pushed to the session's branch.

The flag has limits, which she should review under the troubleshooting topic of resumed sessions losing unpushed work. If her runners sit behind a self-hosted Agent Proxy, she should check the Git and GitHub limits behind that proxy before setting the flag.